Claude may reply to a person's unmentioned messages under the `mention_only` reply mode, and use instructions or an environment that neither the channel nor its workspace stores. Both are expected in Claude Tag when the channel was started from another channel. The originating channel, its parent, sits between it and the workspace as an extra level while the parent is public and in the same workspace, and only those two settings pass down, with the source type `slack_parent_channel`. The Claude Tag API (beta, Claude Enterprise only) calls such a channel a code channel.